**Q: Traffic is fine, sales aren't. Which part of the Shopify Sales & CRO Skills - Automations.app plugin handles that?**

Use the `shopify-conversion-funnel-diagnostics` skill. It diagnoses why a Shopify store is not converting, working from two inputs: the store's URL and aggregate funnel data, meaning totals for how many shoppers reach each step on the way to a purchase. From those it identifies the step that is losing sales. It also distinguishes tracking issues, so that an apparent drop caused by measurement is told apart from a real loss of shoppers. The skill ends by recommending a measured fix. It is one of ten skills in this plugin, which is listed in the Claude marketplace.